Students in grades K–2 attempt a problem before any strategy is modeled, and they find their visual model, whether a tape diagram, number bond or drawing, already on the worksheet or anchor chart rather than merely offered. During Explore they meet at least one start-unknown problem and one change-unknown problem, and one of those two types is the target of the exit ticket. Sets for add/subtract story-problem standards cover add-to, take-from, put-together/take-apart and compare. These rules, labeled CGI, govern lessons not confirmed as Illustrative Mathematics in the math reference of the `k12-lesson-plan-creation` skill for Claude for Teachers.